**New to long conversations on the Claude API. After my code summarizes the history, Claude Fable 5.1 loses constraints the user set early on. What fixes that?**

What your code does is client-side compaction: condensing a long conversation into a summary so it can continue in a fresh context window. Claude Fable 5.1 responds well when the summarization instruction spells out what has to survive, such as constraints, decisions, and exact details, so name those explicitly in your summarization prompt.

The instruction is only your job because you compact on the client. Server-side compaction, where the platform handles it, already tells the model what to retain, so a custom instruction is aimed at developers writing the summary step themselves.